Tools connected to a Slack channel are available to Claude when it works in that channel. If a teammate tags Claude there with a request that calls for one of those tools, Claude is able to use it. That link between a channel's connected tools and Claude's abilities in the channel is part of Claude Tag, which adds Claude to a Slack workspace as a member.